Claude can add visual polish to a spreadsheet it has already created when the user asks in a follow-up prompt. For a campaign dashboard, the request can cover data visualizations and dropdown menus: heat maps to show patterns, charts for larger trends, and dropdowns for easy filtering. These touches improve the quality of the output and are requested in the same conversation.